`availableModelsMatch` and `deniedModels` are Claude Code settings keys that tighten the `availableModels` setting, which restricts the models users can pick. With `availableModelsMatch`, each model ID entry in `availableModels` permits only the version it names. `deniedModels` blocks specific models, and the block holds even for a model that `availableModels` permits. Both keys work only in managed settings, the configuration an organization deploys. They do not belong in user, project or local settings files, although `availableModels` itself can go in any of the four.